**What's `read_reason` for on a compliance review item?**

It tells you why your organization is able to read the item. In the `BetaComplianceReviewItem` object returned by `GET /v1/compliance/review/items/{item_id}`, part of the Claude API's beta Compliance API, `read_reason` is an object with a `type`. The type `safeguards_review` means that Anthropic flagged the item for your organization to review:

```json
"read_reason": {
  "type": "safeguards_review"
}
```

Don't write code that assumes `safeguards_review` is the only possible value. New types of read reason can appear, and your parser should accept one that it doesn't know.